It is past midnight, and a home care worker who speaks mostly Spanish cannot sleep because of a conversation she must have with her client's family in the morning. No office is open to advise her. Ask Aya, the AI support tool that the National Domestic Workers Alliance (NDWA) built on Claude, was made for this kind of moment. It gives domestic workers help in English or Spanish, at any hour. If her question turns out to be high-stakes, Ask Aya has a built-in handoff that connects her to a trusted human expert. Anthropic's case study lists NDWA as a small organization in North America that uses the product Claude for Nonprofits, and it files the story under the industry category Beneficial Deployments.